**Q: I load the Zoom Video SDK from the CDN and my own code sits in a `<script type="module">`. Sometimes the SDK isn't there when my code runs. What's going on?**

That's a race condition: with the CDN build of the Zoom Video SDK for Web, the SDK may not have loaded yet when your module executes. The Zoom plugin (anthropics/knowledge-work-plugins) fixes it with a helper that checks every 100 ms for the `WebVideoSDK` global and rejects once the timeout, 10000 by default, has passed. Await it before calling `createClient()`.

```javascript
function waitForSDK(timeout = 10000) {
  return new Promise((resolve, reject) => {
    if (typeof WebVideoSDK !== 'undefined') {
      resolve();
      return;
    }
    const start = Date.now();
    const check = setInterval(() => {
      if (typeof WebVideoSDK !== 'undefined') {
        clearInterval(check);
        resolve();
      } else if (Date.now() - start > timeout) {
        clearInterval(check);
        reject(new Error('SDK failed to load'));
      }
    }, 100);
  });
}

await waitForSDK();
const ZoomVideo = WebVideoSDK.default;
const client = ZoomVideo.createClient();
```